Haiku 5.5, when used in Claude Code on the Anthropic API, runs with a context window of 1 million tokens, and it does so on every plan. The large window comes with a pricing condition. Once the prompt of a Haiku 5.5 request grows longer than 100K tokens, that request costs more per token than one with a shorter prompt. Anthropic's pricing page lists both rates.